**What `"attestation": null` means in security posture results**

A `null` `attestation` on a control in the Claude Compliance API security posture response means that no attestation is shown. It is not proof that nobody attested. The response shows only certain kinds: Completed and Accepted risk attestations on manual controls, and accepted risks alone on automatic controls. Other kinds, such as a Failed attestation or a Completed attestation on an automatic control, are left out. The Activity Feed also records attestations of the kinds that this response omits.